A solar installer's quoting assistant has Claude look at a roof photo, call a pricing tool and start a slow shading simulation that reports back later. The Java team wants to re-quote last season's leads in bulk and asks whether the whole design carries over.

Part of it does. The Message Batches API, which processes Messages API requests asynchronously at 50% of standard prices, supports most Messages API features. The photo works because vision works, the pricing tool works because tools work, and caching is available too.

The slow simulation is the problem if it depends on async tools. A batch request can use neither the wait tool nor `status` on a `tool_result`, the block that carries a tool's output back to Claude. For the bulk version, the team can run the simulations beforehand and include the finished figures in each request's prompt.